**Can I strip some thinking blocks from history, or is it all or nothing?**

Partial removal works from the ends. On Claude models with preserved thinking, such as Claude Sonnet 5.6, the prefix check doesn't compare thinking blocks as content, but the ones you send must form an unbroken run. Every block except the first one sent needs the same previous thinking block it had when Claude produced it.

Say a conversation has thinking blocks 1 through 4. Sending 3 and 4 satisfies the rule, as does sending 1 and 2, or none at all. Sending 1, 2, and 4 fails, because block 4 originally followed block 3. You can omit the oldest, the newest, or all of them, but not one in between.